**Someone told me the main payoff of the Skill 9 workflow in Anthropic's bio-research plugin is the stack of documents you end up with. Is that how it sees things?**

Not quite. The Skill 9 Meta-Framework of the scientific-problem-selection skill does produce documentation, but it ranks something else as the most important outcome: the confidence of knowing that you are working on a well-chosen problem backed by rigorous planning. It calls that confidence "priceless." The reasoning rests on two claims the framework makes in closing. One is that "The highest-leverage work in science is choosing the right problem." The other is that investing in systematic planning pays dividends for years, because it helps a researcher spend finite time wisely.